`aws-external-anthropic` appears in two places on a signed request to Claude Platform on AWS. It begins the host, `aws-external-anthropic.{region}.api.aws`, and it is the service name for SigV4, the AWS request-signing scheme. Paths on that host follow the Claude API pattern `/v1/{endpoint}`. Inference requests and resource requests need one more element, the `anthropic-workspace-id` header. Neither Amazon Bedrock integration, `bedrock-mantle` or `bedrock-runtime`, has an equivalent header.